At a fintech startup, every engineer uses Claude Code through Amazon Bedrock, and the platform lead, Wei, assumes that this arrangement also covers having Claude comment on the team's GitHub pull requests. He goes looking for how to enable it from the cloud side.

The feature Wei has in mind is Code Review, and cloud provider access isn't enough for it. Code Review requires a Claude organization on a Team or Enterprise plan. That holds even when developers use Claude Code through Amazon Bedrock, and it holds equally for Google Cloud's Agent Platform and Microsoft Foundry.

Wei's next step is to find out whether the company has a Claude organization on one of those two plans, and to get one if it doesn't. An Owner or Claude Ship admin of that organization then turns on Code Review.